Quarter-end is close, and a client service associate has a dozen meetings to prepare for. For each one he has to look back over what was bought, sold and moved, and his team lead also wants to know whether anything is showing up across many clients at once.

With the Addepar MCP connector, investment professionals can use Claude for three jobs that fit this week: reviewing transactions, identifying trends across clients, and gathering the data needed to prepare for a quarterly review. The associate can ask Claude about one client's recent transactions, then widen the question to patterns across clients for his team lead, and then collect the figures for each meeting. He writes these requests in plain language, and the answers are grounded in the firm's Addepar data.